When someone reports that the organization's provided MCP servers are missing, ask whether they work in the Claude Desktop app. A Cowork session won't have those servers, and neither will the Code tab on a third-party deployment. In both cases Claude Code skips the managed setting that lists the servers, `managedMcpServers` (supported from v2.1.259), even when an administrator placed it correctly in an admin source such as server-managed settings.